**Q: I assumed my subagents in the Claude Agent SDK could stop and ask the user multiple-choice questions, the same way the main agent does. Is that wrong?**

It is, for now. `AskUserQuestion`, the tool Claude calls to put clarifying questions with selectable options in front of a user, is not currently available in subagents spawned via the Agent tool. Your `canUseTool` callback, which is where `AskUserQuestion` calls normally arrive, should not be expected to receive one from such a subagent. Say a subagent is setting up a project and the database choice is still open: it can't use `AskUserQuestion` to settle that with the user, so design the workflow without relying on it there.